**API keys for the Claude API**

API keys for the Claude API are created in the Claude Console. An organization that wants to build with the API first creates a Claude Console account and then makes its keys there, in the same product where it adds team members and sets up billing. The API access that goes with those keys is subject to Anthropic's Commercial Terms of Service.